**Outputs synced, so can I skip straight to downloading?**

*On our self-hosted Claude Managed Agents server I've seen `session.files_synced`, the event for finished copying. My Python code goes right to the download. Am I missing a check?*

One check sits between those steps. Outputs that the server couldn't store are reported as `session.error` events, so list the session's events with that type and both betas:

```python
betas = ["managed-agents-2026-04-01", "self-hosted-files-2026-12-09"]

errors = client.beta.sessions.events.list(
    session_id, types=["session.error"], betas=betas
)
```

Review what comes back, then list and download the files. The client must point at your server, since the hosted service refuses `self-hosted-files-2026-12-09`. The Files API is in preview on self-hosted servers, and file events such as `session.files_synced` are subject to change.